**Q: If I archive a customer's linked workspace while offboarding them from EFS, that wipes its files, right? And I can restore it if I need something?**

Neither is true. When you end Enterprise Frontier Safeguards (EFS) for a customer on Claude Platform, archiving a workspace linked to their user profile is irreversible. It detaches the workspace's bucket and stops requests, though not always immediately.

The workspace's files and message batch results are not deleted by archiving. Once the workspace is archived, you also lose the ability to download or delete them. Handle the data beforehand: download the files and results that you need, and delete those that you must erase.